**Q: What arguments does `/voice` take in Claude Code? And why did my Mac ask about the microphone when I ran it?**

The `/voice` command controls voice dictation and accepts an optional mode:

| Command | Result |
| :- | :- |
| `/voice` | Flips dictation on or off and leaves the mode unchanged |
| `/voice hold` | Turns it on in hold mode (record while a key is held) |
| `/voice tap` | Turns it on in tap mode (tap to start, tap to send) |
| `/voice off` | Turns it off |

The macOS dialog came from the microphone check that Claude Code performs whenever you enable dictation. If your terminal has never been granted microphone access, that check brings up the system permission prompt.